`updateQuote` and `provisionQuote` are the two PATCH operations in the Quote tag of the Zoom Commerce API, according to the Commerce reference in the partner-built Zoom plugin (anthropics/knowledge-work-plugins).

```
PATCH /commerce/quotes/{quoteReferenceId}
PATCH /commerce/quotes/{quoteReferenceId}/fulfillment
```

`updateQuote`, on the first path, updates a subscription quote for a Zoom partner. `provisionQuote`, on the second path, submits a subscription quote for provisioning.